**Billing error while enabling PR Steward: do I need to fix something?**

*So I finally got around to turning on PR Steward for our pull requests, and the Claude Ship page threw this at me: `PR Steward can't be enabled right now: billing setup is temporarily unavailable`. Should I go digging through our billing settings?*

Wait a few minutes and try again. That's the step to take for this message, which appears on the **Claude Ship** page (https://claude.ai/admin-settings/claude-ship) during PR Steward setup. Don't mix it up with `PR Steward hasn't started: billing for PR Steward isn't set up`. That one is a comment posted on a GitHub pull request, and it does need action from an Owner or Claude Ship admin.